**Which Claude models won't let me switch thinking off?**

Nine models on the Claude API always run adaptive thinking, the mode in which Claude determines when and how much to think. You can't turn it off on any of these:

- Opus: Claude Opus 5.6 (`claude-opus-5-6`) and Claude Opus 5.5 (`claude-opus-5-5`)
- Sonnet: Claude Sonnet 5.6 (`claude-sonnet-5-6`)
- Fable: Claude Fable 5.2 (`claude-fable-5-2`), Claude Fable 5.1 (`claude-fable-5-1`), and Claude Fable 5 (`claude-fable-5`)
- Mythos: Claude Mythos 5.2 (`claude-mythos-5-2`), Claude Mythos 5.1 (`claude-mythos-5-1`), and Claude Mythos 5 (`claude-mythos-5`)

"Always on" describes the mode, not every response. Because the thinking is adaptive, these models can still skip it for a request that doesn't need it. To get less thinking, lower the `effort` parameter, for example with `output_config: {"effort": "low"}`.